**Is there any trace of it when a Claude Tag credential someone sent in for approval gets turned down?**

Yes. In claude.ai, a person can submit a credential for approval through a setup link, and the Activity Feed has a separate event for each step:

- **Submitted:** `ccr_agent_proxy_provisioning_link_submitted`
- **Approved:** `ccr_agent_proxy_provisioning_link_enabled`
- **Rejected:** `ccr_agent_proxy_provisioning_credential_rejected`

The names don't follow one pattern. The rejection uses `provisioning_credential_`, while the other two use `provisioning_link_`, so a filter on the link prefix skips rejections. The feed records these steps only while the Compliance API is on for your organization. The Claude Tag API itself is a beta, available to Claude Enterprise organizations only.